**Claude is Claude wherever it's hosted, right? Our app runs on Vertex AI, so I assumed any client setup and model ID would do for eval code.**

That assumption is wrong. Client classes and model-ID formats are specific to the provider, and they differ across the first-party Anthropic API, Claude Platform on AWS, Amazon Bedrock, Vertex AI and Foundry.

Check which provider the app under test calls, then write the eval runner with that provider's client class and model-ID format. For you, that means the Vertex AI ones. The requirement covers all of the runner's code, including judge calls, the requests in which a model grades the app's outputs.